**What kind of work is InfoTrack's data meant to support inside Claude, and how does InfoTrack's listing describe its quality?**

Three kinds of workflow are named on InfoTrack's Claude marketplace listing: due diligence, conveyancing and compliance. The listing says that InfoTrack's data powers these workflows directly within Claude. On quality, it describes what InfoTrack delivers as "authoritative, source-of-truth data". That phrase is the listing's own claim about the product. It sits beside the listing's statement that the InfoTrack plugin, which handles Australian legal, property and compliance searches, runs real-time searches across official government and regulated registries.